**Q: If I leave the version out of my Claude Code plugin's manifest, it's treated as 0.1.0. Do I have that right?**

Yes. According to the manifest reference in Anthropic's plugin-dev plugin, the `version` field in `plugin.json` defaults to `"0.1.0"` if it is not specified. When you do set it, the value is a string in semantic versioning format, which means three numbers in the order MAJOR.MINOR.PATCH:

```json
{
  "name": "api-tester",
  "version": "2.1.0"
}
```

In that example the major number is 2, the minor number is 1 and the patch number is 0. The default, `"0.1.0"`, is also the value the reference associates with initial development.